SEP-2133 is the Model Context Protocol (MCP) Specification Enhancement Proposal that permits experimental extensions. Under it, any Working Group (WG) or Interest Group (IG) can experiment with an extension in an `experimental-ext-` repository before a formal SEP is written for that extension. The permission covers both kinds of group and is not limited to particular ones. The MCP roadmap presents starting such an experimental extension as one way to get involved in the project.